An editor oversees six contributors whose drafts all sound different, and she keeps sending pieces back because their claims have no numbers behind them. Two of Copy.ai's uses of Claude address these problems, according to Anthropic's case study on the go-to-market AI platform. The first is brand voice adaptation: the platform uses Claude to maintain a consistent brand voice across various content types and authors, which is the issue when several writers produce different formats for one company. The second is research and fact-checking: Claude helps gather relevant statistics and facts and incorporate them into content to substantiate its claims. The first use concerns how the writing sounds, and the second concerns what supports the statements in it.